An agency creates a new Anthropic workspace for each project and now has about 140. Its infrastructure lead wants spans exported from every one except a sandbox, including projects that start next month.

Listing them one by one won't work. In the Anthropic Terraform provider, a configuration of `anthropic_beta_telemetry_destination` can list at most 100 workspaces. The `workspaces` argument takes `all`, `include` or `exclude`. The `all` option covers every current and future workspace, and `exclude` does the same but skips the ones listed. To cover more than 100, use `all`, or `exclude` with the workspaces to leave out, which fits this case:

```terraform
workspaces = { exclude = { workspace_ids = ["wrkspc_..."] } }
```

On Claude Platform on AWS, both `all` and `exclude` apply to every Region.